**Iterating a tool runner again after a failure**

A failed run doesn't make a `BetaToolRunner` unusable in the Anthropic TypeScript SDK. After a failure, which includes exiting the loop over a stream that failed, this beta tool runner accepts a new `for await` iteration. The failure shows up as a rejected promise for the first run, while a subsequent call hands back the promise belonging to the next run. The method that returns both promises is `done()`.

```ts
// After an earlier run failed and its done() promise rejected
for await (const message of runner) {
  console.log('Message:', message);
}
const finalMessage = await runner.done(); // promise for this next run
```